Renaming or pinning a chat or task without sending a message earns that one session an extra retention period in older versions of Claude Desktop on third-party (3P). Switching a connector or tool on or off reaches further: starting with Claude Desktop 3.1623.0, it can preserve every idle chat and task of that user for another period. Neither kind of action counts as activity for automatic deletion of idle sessions once a device runs Claude Desktop 6.28899.2 or later.